**`ai-integration.md` in the Zoom plugin's RTMS skill**

`ai-integration.md` is an example file in the RTMS skill of the Zoom plugin, a partner-built Claude plugin in the GitHub repository anthropics/knowledge-work-plugins. Its path is `partner-built/zoom-plugin/skills/rtms/examples/ai-integration.md`. Titled "AI Integration Patterns", the file shows how to connect Zoom RTMS, whose `@zoom/rtms` client hands audio and transcript data to callbacks, to AI services for transcription, analysis and meeting assistants. The examples are written to work with meetings, webinars and Video SDK sessions.